**Q: Concrete examples of a first enterprise AI pilot?**

A: Anthropic's Enterprise AI Transformation Guide offers two in its chapter on launching a pilot. One is an internal chatbot, which might answer common IT and support questions and reduce the burden on the help desk. The other is deploying a coding agent like Claude Code, which could accelerate software development while improving code quality across multiple business units. The guide gives these as illustrations of its suggestion to pick one or two initial projects that demonstrate AI's value, build organizational capability and span different business functions.